# How to block `.env` reads in Claude Code on Windows

A `Read` deny rule stops Claude's built-in file tools in Claude Code from reading matching paths.

**1. Convert the path.** Before it compares a path with a rule on Windows, Claude Code rewrites the path in POSIX form. `C:\Users\alice` is matched as `/c/Users/alice`.

**2. Pick a prefix.** `Read` and `Edit` rules take gitignore patterns, and the prefix sets the starting point. `//` begins at the filesystem root, as in `Read(//Users/alice/secrets/**)`, and `~/` begins at your home directory, as in `Read(~/Documents/*.pdf)`. A single `/` begins at the settings source that defines the rule, as in `Edit(/src/**/*.ts)`. No prefix, or `./`, begins at the current directory, as in `Read(*.env)`.

**3. Pick the reach.**

- `Read(.env)` and its equivalent `Read(**/.env)` cover any `.env` at or under a directory the rule anchors at, for instance the current directory. From v2.1.325, each additional directory counts as an anchor. A `.env` in another project or above every anchor is not blocked.
- `Read(//c/**/.env)` covers the whole C drive.
- `Read(//**/.env)` covers all drives.

**4. Save the rule.** To apply it inside every project, put it in user settings, `~/.claude/settings.json`, with a `//` or `~/` prefix:

```json
{
  "permissions": {
    "deny": [
      "Read(//**/.env)"
    ]
  }
}
```

Avoid the single-slash form in that file, where it points into `~/.claude`. A deny rule of `Read(/secrets/**)` there guards `~/.claude/secrets/**` and does nothing for a project's `secrets` directory.

In Bash, a command that reads files without naming them, such as `grep -r pattern .`, can still read a denied file.